List Connector Request Requesters is a `GET` endpoint in the Claude platform's beta Connector Requests API. For one directory connector, identified by `directory_connector_id`, it lists the organization members who asked for it. The list contains one entry per request and is sorted with the newest entry first.

```
GET /v1/organizations/connector_requests/{directory_connector_id}/requesters
```